Hannah, a climate researcher, keeps her ocean temperature work in a Claude project that uses the new version of projects, which is in beta. She wants to see warming spread across her study region year by year and asks for it inside the project, but no animation comes.

The cause is where the chat lives. Claude Science animations aren't available in the new version of projects (beta). To get one, Hannah starts a chat outside the project, on a computer, with Claude Science added. There she attaches her yearly temperature data, or asks Claude to run a simulation, and then requests an animation.

The resulting file includes the data it displays, so she checks it before she shares the chat or the single result.